**`max_tokens` and `task_budget` compared on scope and enforcement**

`max_tokens` applies to one Claude Messages API request and is enforced: generation in that request cannot pass it. `task_budget`, a beta setting enabled with `task-budgets-2026-03-13` on supported models, applies to an entire agentic loop, possibly many requests long, and is only advisory. Since they measure different spans with different force, the API imposes no ordering between them. This Python fragment for Claude Opus 5.6 has a per-request cap twice the size of the loop target:

```python
max_tokens=128000,
output_config={
    "effort": "high",
    "task_budget": {"type": "tokens", "total": 64000},
},
```